**Q: Can something committed in my repo hide MCP tools from Claude in a cloud session? The tool count came up short.**

Yes. When a Claude Code cloud session shows fewer tools available than the server has, as in `3 of 13 tools available`, look in the repository's `.claude/settings.json` for a deny rule. The rule may name a single MCP (Model Context Protocol) tool, or it may name the whole server.

Removing the rule is the fix, with one condition: it applies only if your cloud session reads that file. If you find no such rule, other causes to check include a full tool name over 128 characters and a tool that the server lists only for its own interface.